**Q: I'd like to reproduce Anthropic's compaction-trigger comparison on Claude Haiku 5.5. What was the setup, and how noisy was it?**

The October 21, 2026 test ran on the Messages API with compaction at a token threshold, no tools, adaptive thinking, and Claude Haiku 5.5's default effort, `medium`. Caching used the 5-minute cache, a cache breakpoint on a 5,000-token system prompt, and automatic caching.

Each session was one conversation of 45 requests, with 10,000 tokens of filler per user turn. Assistant turns were one word, with one exception: a reply holding a compaction block was sent back whole. Four settings were compared: triggers of 150,000 (the default), 90,000, and 50,000 tokens, plus no compaction. Each ran three sessions, and costs within a setting agreed to within 4%.